**Decision guide: does the Postman plugin for Claude Code cover your API task?**

A developer who works in Claude Code and handles APIs (application programming interfaces) can check a task against what the Postman plugin is said to do. The matches below come from the plugin's listing in the Claude plugin marketplace.

- **You need to find an API.** The listing says that the plugin can discover APIs.
- **You need code that calls an API.** Generating client code is one of the named abilities.
- **You want to check how an API behaves.** The plugin is described as able to run tests.
- **You want a stand-in for an API.** Creating mocks is on the list.
- **Your API needs published documentation.** The listing includes publishing docs.
- **You want a security review.** Auditing security is the last ability named.
- **You work with collections.** Syncing collections is the first ability named.

A task that fits one of these seven lines falls within the plugin's stated scope. A developer whose work spans several of them is dealing with what the listing calls "Full API lifecycle management", which is its description of the Postman plugin as a whole.

Two further points help identify the plugin. Claude Code is the product that it is built for, and the Postman MCP Server is what powers it, according to the same marketplace listing.